**Method list for the Ruby Files API client**

`upload`, `download`, `list`, `retrieve_metadata` and `delete` make up the methods on `client.files`, the Claude Files API interface of the Anthropic Ruby SDK. `upload` stores a file and returns an object with an `id`. `download` fetches a file, such as one Claude generated. `list` enumerates files and supports `auto_paging_each`. `retrieve_metadata` gets a file's metadata, and `delete` removes a file. All five are used without a beta header in SDK 1.64.0 or later.